**Q: New to Anthropic's legal-clinic plugin here. Where in the clinic profile would I find our active templates, the student roster and the deadline warning rules?**

They sit in three different sections, each shown when you run `/legal-clinic:customize` on an existing profile.

Practice-area templates records which templates are active, such as immigration, housing, small business, family and expungement, along with any local overrides.

Semester holds the active students. It also covers the current semester, rollover rules and the handoff memo format.

Output safeguards holds the deadline warning rules, together with the plain-language standards for client-facing outputs and privilege labeling.

To change any of these, pick the section by name or describe the change in your own words.